**How to obtain HIPAA readiness or Legacy ZDR on each Claude platform**

Start by choosing the arrangement. If your organization handles protected health information (PHI), choose HIPAA readiness. It protects PHI across its lifecycle with encryption, access controls and audit logging instead of requiring immediate deletion, and you do not have to add zero data retention (ZDR). Legacy ZDR is the arrangement in which Anthropic keeps no prompts or responses at rest after the response is returned, except where needed to comply with law or combat misuse.

Then follow the route for your platform.

1. **Claude API (`api.anthropic.com`).** An eligible organization can review and execute the Business Associate Agreement (BAA) and enable HIPAA readiness in the Claude Console. After the BAA is signed and the organization is HIPAA-enabled, supported features can process PHI. For Legacy ZDR, contact the Anthropic sales team.
2. **Claude Platform on AWS.** HIPAA readiness covers the eligible features that this platform supports. Data retention policy matches the first-party Claude API, and you request ZDR from your Anthropic account representative.
3. **Claude Models on Google Cloud (Anthropic managed).** The position is the same as on Claude Platform on AWS: supported eligible features fall under HIPAA readiness, retention follows first-party policy, and ZDR comes on request.
4. **Claude in Microsoft Foundry.** The service is eligible for HIPAA readiness when you meet the requirements specific to Microsoft Foundry. Legacy ZDR must be requested, is limited to eligible customers, and depends on Anthropic's approval.

Finally, look up every feature you plan to call in the feature eligibility table, which lists what each arrangement covers.